Entries under `packages` in a Claude Managed Agents (beta) cloud environment are installed into the sandbox ahead of the agent's use of it. The package managers run in alphabetical order: `apt`, `cargo`, `gem`, `go`, `npm`, `pip`. An environment that lists both `npm` and `pip` packages therefore installs the Node.js packages before the Python ones.